**Free prompt injection screening with nothing to configure**

Approximately zero extra latency and no added cost: that is what Anthropic reports for the prompt injection classifiers that check each computer use request. They run alongside the main model inference and evaluate screenshots and other content for signs of injection. No setting has to be switched on. The condition, stated in Anthropic's May 13, 2026 article on computer and browser use, is that the API request uses the official tool type, `computer_20251124`:

```python
tools = [{"type": "computer_20251124", "name": "computer",
          "display_width_px": 1280, "display_height_px": 720}]
```